**Release tags for Claude Code plugin dependencies: the `<name>--v*` convention**

For a Claude Code plugin dependency with a version range, the dependency's repository needs a git tag named in the pattern `<name>--v*` whose version lies inside that range. If no such tag exists, either loosen the range or verify that the upstream author follows this tagging convention for releases. Claude Code reports the missing tag with the error `... has no git tag satisfying <range>`.